Darnell produces an interview podcast over video sessions. His Linux bot should save each conversation to the cloud and also hand raw sound to his own editing code. He wonders whether to start recording straight away and what the audio side requires.

The Zoom plugin's navigation example for the Zoom Video SDK for Linux, in anthropics/knowledge-work-plugins, starts cloud recording only after a permission check: it calls `startCloudRecording()` when `canStartRecording()` returns `ZoomVideoSDKErrors_Success`. For audio, the example starts the bot's audio and then subscribes on the audio helper so that raw audio callbacks arrive:

```cpp
IZoomVideoSDKAudioHelper* audio = sdk->getAudioHelper();
audio->startAudio();
audio->subscribe();  // For raw audio callbacks

IZoomVideoSDKRecordingHelper* rec = sdk->getRecordingHelper();
if (rec->canStartRecording() == ZoomVideoSDKErrors_Success) {
    rec->startCloudRecording();
}
```

In this code `sdk` is the `IZoomVideoSDK*` that has already joined the session.